**Q: Three machines, the same wrong MCP URL, three different error messages from Claude Code. One only says `Error POSTing to endpoint`. Why the mismatch?**

They are probably running different Claude Code versions, because the message for an HTTP MCP server that returns `404` changed twice:

- Before v2.1.191, a `404` produced the generic `Error POSTing to endpoint` message, with no URL in it.
- From v2.1.191 up to but not including v2.1.219, the "endpoint not found" message included the URL's path as well as its origin.
- From v2.1.219, selecting the server in `/mcp` shows `MCP endpoint not found at <origin>. Check the URL in your MCP config.`, where the origin is something like `https://mcp.example.com` and the path is omitted.

To see the complete configured URL, run `claude mcp get <name>`.